**Q: New associate here. Before Claude's diligence skill starts pulling issues, does it check whether the data room even has what we requested?**

Yes, that is the first step. The diligence-issue-extraction skill in the corporate-legal plugin (Anthropic's claude-for-legal repository) begins by inventorying the virtual data room (VDR). If a VDR MCP connection to Box, Intralinks or Datasite is available, Claude pulls the index. It maps VDR folders to the categories on the diligence request list and notes gaps, meaning request categories with no VDR content, which need a follow-up request. The skill's sample inventory begins like this:

```markdown
| Request category | VDR folder | Docs | Status |
|---|---|---|---|
| Corporate & Organizational | /01-Corporate | 45 | Reviewed |
| Material Contracts | /02-Contracts | 312 | In progress |
```